Model id formats vary by platform, according to the deployment guide in Anthropic's commerce-agents repository. GCP Vertex AI writes dated snapshots with `@`. Microsoft Foundry takes the name of a deployment in your resource, and the defaults match the dateless first-party ids. Managed Agents takes first-party ids. The ids `claude-sonnet-5-5` and `claude-opus-5-5` look the same on Vertex AI and Foundry, while `memory_model` changes:

```
Repo default       claude-haiku-4-5-20251001
GCP Vertex AI      claude-haiku-4-5@20251001
Microsoft Foundry  claude-haiku-4-5
```